# Code review: a draft LLM judge for a Claude eval

The draft below is a prompt for an LLM judge, a second model that grades another model's answer. It checks the top-risk sentence that a Claude model extracted from a project report. The author plans to run it on the same model that did the extraction.

```text
{report}
{answer}
{rubric}
Reply "correct" or "incorrect".
```

**The inputs run together.** The report, the answer, and the rubric (the written rules for correct and incorrect) have no boundaries. Claude Academy's Meridian example eval gives each of the three its own XML tags so that the judge is less likely to mix them up. The tag names here are illustrative:

```text
<report>{report}</report>
<answer>{answer}</answer>
<rubric>{rubric}</rubric>
```

**The output shape is only requested.** The judge's ruling on an answer, its verdict, is useful only when code can count it. Use structured outputs: send a JSON schema with the request, describing which fields the JSON may hold and what each can contain. The response then has to match that schema.

**Only two outcomes are allowed.** With nothing but `correct` and `incorrect` on offer, an unsure judge has to guess. Add `unknown`, the most important of the three values, so that it can say it can't tell. In the Meridian layout, a response looks like this:

```json
{"explanation": "...", "verdict": "unknown"}
```

**The author grades itself.** Switch the judge if possible. Grading with a different model from the one that wrote the output is generally best.